**Review before or review after: which does eval hill-climbing use?**

*And if I resume in a new session next week, is that preference recorded anywhere?*

Both modes exist, and you pick one when approving the plan for `/claude-api hillclimb`, the loop that edits a Claude-powered app and reruns its eval each round.

- **Default:** the round's change is applied, and you review the result afterward.
- **Alternative:** you are shown each round's diff and give a yes or no before that round runs.

Your choice is saved in the loop's on-disk state file, `_state.json`, under `approve_each_round`:

```json
{ "current_round": 2, "reps": 2,
  "approve_each_round": false }
```

That snippet is a fragment of the file, with per-round approval switched off. Because the setting lives on disk, it survives an interrupted session.